The manager of a farming co-op follows progress on a Claude-based irrigation advice line through a status document that the developer updates by hand after each tuning round. It is usually a round behind.

Hillclimb eval reports carry this kind of text themselves. The `narrative` field inside the optional `summary` object of `state.json` is a running executive summary in markdown, written by the model. It is rewritten after every round of changes, and it is finalized as a 4-part summary.

The developer can point the manager to `report.html`, which the renderer produces from `state.json`, and retire the separate document. One caution applies: because the text is rewritten and not appended to, a narrative read midway reflects the latest round and may differ from what the manager saw earlier. `narrative` is optional, so a state without it shows no such summary.